An existing AWS KMS key can serve Claude customer-managed encryption keys (CMEK) once its key policy is replaced, so creating a new key is optional. One exception adds work: if the key already protects Claude data, the replacement policy needs one more statement. Separately, the policy can narrow the key to specific workspaces, which is done by listing those workspaces' compartment IDs.